The assistant message in a Claude API tool-use follow-up has to carry the `thinking` blocks of the last response whenever thinking is on. Reusing the complete `content` array unchanged satisfies this whether or not any thinking was returned. A block must go back even when its `thinking` field is empty, which is the default display on Claude 4.7 and later models. In the Anthropic Python SDK, the message is built from the previous `response`:

```python
assistant_message = {"role": "assistant", "content": response.content}
```